Petra advises a Dutch trading group that builds no AI itself but handles other companies' systems on their way to European customers. She needs to tell its intermediary positions apart. The ai-inventory skill in Anthropic's claude-for-legal ai-governance-legal plugin gives three EU AI Act role tests that fit.

An importer brings an AI system into the EU from a provider established outside the EU. A distributor makes an AI system available on the EU market without being the provider or the importer. An authorized representative is established in the EU and acts on behalf of a non-EU provider. The provider here is the party that develops the system, or has it developed, and markets it or puts it into service under its own name or trademark.

Petra applies the tests to each system separately, and the one-sentence basis is tagged `[verify against current AI Act text]`.